**Project context delivered in the conversation**

Not every customization in the Claude Agent SDK works by editing the system prompt. One method leaves the system prompt exactly as it is and places its text in the conversation, where Claude reads it as project context. Anyone checking a logged request for these project instructions should therefore look among the conversation messages rather than in the system prompt. The method that behaves this way is CLAUDE.md, the per-project instructions file.